Before launch, the developer of a garden-planning assistant writes a short fact sheet for her support team. Two blanks remain: how much reasoning the model does when she sets nothing, and how recent its built-in knowledge is when customers ask about newly introduced plant varieties.

The assistant runs on Claude Opus 4.8, which uses adaptive thinking: the model decides how much to think, steered by the effort parameter. On the Claude API, that parameter defaults to `high` for Claude Opus 4.8, so requests that leave it unset run at `high`. For the second blank, Claude Opus 4.8 has a reliable knowledge cutoff of January 2026, the date through which its knowledge is most extensive and reliable. Its training data cutoff is also January 2026. The release date of May 28, 2026 is later, and it is not the date to quote for knowledge.